**Q: I came across a reconciliation skill in Anthropic's knowledge-work-plugins repo. What does it do, and can I sign off on its output directly?**

The skill lives at `finance/skills/reconciliation/SKILL.md` in the finance plugin of the GitHub repository anthropics/knowledge-work-plugins. It reconciles accounts by comparing general ledger (GL) balances to subledgers, bank statements or third-party data. Its argument hint is:

```
argument-hint: "<account> [period]"
```

You should not sign off on the output unreviewed. The skill says that it "assists with reconciliation workflows but does not provide financial advice," and that qualified financial professionals should review every reconciliation before sign-off.